The S3 archiving example, `archiveToS3`, in the Recording & Transcription guide of the partner-built Zoom plugin for Claude builds the object key (the file's name within the bucket) from four pieces: the `recordings/` prefix, the meeting's UUID, the file type in lower case, and the file's extension.

```javascript
const key = `recordings/${meetingUuid}/${file.file_type.toLowerCase()}.${file.file_extension}`;
```

The type comes from `file.file_type` and the extension from `file.file_extension`.